**`couldn't reach api.anthropic.com to load your organization's policy`**

```text
Cloud sessions aren't available: couldn't reach api.anthropic.com to load your organization's policy. Check your network or proxy.
```

Claude Code v2.1.296 and later prints this line when the organization policy request fails because there is no route to the API. You see it on starting, resuming, or messaging a cloud session from your shell, with a flag such as `--cloud` or `--teleport`. Check the network or proxy, then run the command again.